A veterinary clinic group gave Claude a private path to its appointment server in spring, switched on its own encryption key in summer, and added a second path in autumn. The developer assumes the key now covers both setups and writes that in the team wiki.

That entry needs a correction. The private paths are Claude Enterprise MCP tunnels, which protect traffic between Anthropic and the tunnel client and proxy in your network. With customer-managed encryption keys, your key encrypts two things on a tunnel: the tunnel's name and its certificate authority (CA) certificates. Timing is the condition, because the key covers only the names and CA certificates added while it is active. The autumn tunnel's name and CA certificate qualify. The name and CA certificate added in spring, before the key was active, do not meet that condition.